**Q: Adding one more credential to a Bundle fails with "the bundle holds as many credentials as it can". What are my options?**

That message belongs to the error code `credential_limit_exceeded`, which the Claude Tag API (in beta, for Claude Enterprise organizations only) returns with status `400`. Your Bundle has reached its credential limit, so there is no room for the credential that you are adding. The code appears in `error.details.error_code` of the response.

You have two ways forward. Delete one of the Bundle's credentials and then send the request again, or add the new credential to another Bundle.